**Q: Zoom Cobrowse privacy masking: which elements can it hide?**

Privacy masking in the Zoom Cobrowse SDK hides chosen fields from the agent. It supports text nodes, form inputs and select elements. It does not support `<img>` elements or links. The `zoom-cobrowse-sdk` skill in the partner-built Zoom plugin for Claude shows masking configured through the `piiMask` setting, with CSS selectors and HTML attributes:

```javascript
const settings = {
  piiMask: {
    maskType: "custom_input",           // Mask specific fields
    maskCssSelectors: ".pii-mask, #ssn", // CSS selectors
    maskHTMLAttributes: "data-sensitive=true" // HTML attributes
  }
};
```

Point those selectors at text, inputs or selects, since images and links are outside what masking supports.